**Q: I don't want even a short window where channels can use an unrestricted credential. In Claude Tag, how do I lock down methods and paths before it goes live?**

Use a new bundle and give it places last. A bundle is a named set of connectors and other access that Claude Tag takes on only where the bundle applies, and it applies nowhere until you choose places for it.

1. Create a new bundle and add the connector to it.
2. Under **What's in it**, open the menu on the connector's row, select **Edit**, and narrow the credential by HTTP method or path.
3. Only then add the bundle's workspaces or channels.

Adding the connector on the **Claude's connectors** tab wouldn't achieve this, because a service's first credential there is on everywhere as soon as it's saved.